Adding a call-prep command to an existing Claude Enterprise plugin ends with one upload from Python. Open the rebuilt zip with mode `"rb"`, wrap the file object in a list, attach a note, and read the returned version's fields:

```python
client = anthropic.Anthropic()

with open("dist/sales-toolkit.zip", "rb") as archive:
    version = client.organization.plugins.versions.create(
        "plugin_01Hq3vX8kZcN2mB7pR4tY9wL",
        files=[archive],
        release_notes="Adds the call-prep command.",
    )

print(f"id: {version.id}")
print(f"manifest_version: {version.manifest_version}")
```

The Anthropic Python SDK method used here, `client.organization.plugins.versions.create`, calls the Plugins API with the `write:plugins` scope. It accepts only plugins the organization owns in a `manual` marketplace.